# Questions and Answers: Claude Model Names, IDs and When to Use Fable

**What are the current Claude models and their API IDs?**
Each of the four tiers has a current model. Claude Fable 5.1 is `claude-fable-5-1`, Claude Opus 5 is `claude-opus-5`, Claude Sonnet 5 is `claude-sonnet-5`, and Claude Haiku 4.5 is `claude-haiku-4-5`. The ID is the value passed in the `model` parameter of a Claude API call.

**Which model does `claude-fable-5-1` select?**
It selects Claude Fable 5.1, the current model in the Fable tier. Fable is Anthropic's most capable tier. It ranks above Claude Opus and is built for the toughest challenges.

**Should an app use Fable by default, since it is the most capable?**
No. Fable costs more than Opus, so reserve it for work where the added capability is worth the price. More generally, defaulting to the smartest model can lead to an API bill that surprises you.

**Is the cheapest model a safe default instead?**
It is not automatically safe either, because its output might not hold up. The choice of model affects quality and cost together.

**What rule decides between the tiers?**
Use the cheapest model whose output you would actually ship. Claude Haiku 4.5 is plenty for a two-sentence definition, whereas a comparison on drafting a regulatory response would probably favor Claude Opus 5.

**Which tier fits most production work?**
Claude Sonnet does, thanks to its balance of intelligence, speed and cost.